**Spotted a `traceparent` header on our outgoing Claude API requests. Who adds it, and can it be removed?**

The Anthropic SDK may well be the sender. Its OpenTelemetry `propagation` setting is on by default, so trace context and baggage headers go out with requests, and `traceparent` is one of the headers that carry trace context. HTTP client instrumentation can send such headers too, and that overlap is a typical reason to stop the SDK's copy.

Set `ANTHROPIC_OPEN_TELEMETRY_PROPAGATION=false`, or use the `propagation` option in code (`option.WithOpenTelemetryPropagation()` in Go, `OpenTelemetry::propagation()` in Rust). The SDK keeps emitting spans afterwards, since only its headers stop. Every SDK offers the option except C#. A client that receives `open_telemetry` in code ignores the variable, so set `propagation` in code for that client.